**Attribute access on a raw Claude API response after upgrading**

Logging code that pulls the body from a raw response by attribute needs editing when a Python project goes from `anthropic` 0.x to 1.x. On results of `.with_raw_response`, the body now comes from method calls, awaited if the client is async. A function signature annotated with `LegacyAPIResponse` needs a replacement annotation too. `.content` turns into `.read()`, and `.text` turns into `.text()`.

```python
# 0.x
body = raw.content
# 1.x
body = raw.read()
```